Home brewers enter two gravity readings and want an alcohol percentage with no explanation. The app calls Claude Sonnet 5.6 through the Messages API, sends the question as a user message, and follows it with a `role: "system"` message holding the formula. Some answers come back wrong even though every request succeeds.

The position is valid, but placement can affect calculations on Claude Sonnet 5.6. When a question asks for only a calculation's result, a mid-conversation system message with instructions or reference text directly after it can lead to an incorrect answer. The recommended arrangement drops the system message and puts that text ahead of the question, within the same user message:

```json
{"role": "user", "content": "Use ABV = (OG - FG) x 131.25. OG is 1.060 and FG is 1.012. Give only the ABV."}
```